Codebase-specific implementation choices, pattern conventions and design trade-offs are the topics covered by the insights that one Claude marketplace plugin adds to Claude's responses. General lessons about programming are deliberately not the focus; the commentary is tied to the code the user is working in. That plugin is Explanatory Output Style, which recreates the deprecated "Explanatory" output style.